Ableton Knowledge is a plugin in the Claude marketplace, made by Ableton. It lets users ask Claude questions about seven Ableton products: Live, Push, Move, Note, Cloud, Link and Max for Live. The marketplace listing labels the plugin "Experimental" and states: "This is a prototype and not an official Ableton product." Ableton is therefore named as the maker of the plugin, while the listing keeps it outside the company's official products.